**Q: Is there a log of when my scheduled task ran in Claude Code Desktop? I only see recent entries.**

There is. A scheduled task's detail page has a history that lists every past run, and runs that were skipped appear in it too. Older entries load when you click **Show more**, so keep going back that way if the date you want isn't visible yet. You get to the detail page from the **Code** tab: click **Scheduled** in the sidebar (**Routines** if your app shows the earlier name), then click the task. To see what Claude did in a particular run, click that run's row in the **History** list, which opens the session it started.